Up to 10 points of added task success on the hardest problems is the gain Anthropic reported from its internal benchmarks in the Code w/ Claude SF recap of May 12, 2026. The company attributed the lift to a Claude Managed Agents feature that has a separate grader send an agent back to revise until it satisfies the developer's rubric. That feature is named outcomes.